**The `multi_modal_llm` argument**

`multi_modal_llm` tells LlamaIndex's `MultiModalLLMCompletionProgram.from_defaults` which LLM the structured-output program uses to read its images. The Claude Cookbook LlamaIndex multi-modal notebook, written in Python and published March 8, 2024, gives it an instance of `AnthropicMultiModal`, the LlamaIndex class for image understanding and reasoning with Anthropic models. That instance is created with `max_tokens=300` and stored as `anthropic_mm_llm`.

```python
from llama_index.multi_modal_llms.anthropic import AnthropicMultiModal

anthropic_mm_llm = AnthropicMultiModal(max_tokens=300)

llm_program = MultiModalLLMCompletionProgram.from_defaults(
    output_cls=TickerList,
    image_documents=image_documents,
    prompt_template_str=prompt_template_str,
    multi_modal_llm=anthropic_mm_llm,
    verbose=True,
)
```